# Glossary: terms for reading Compliance API session data

The Compliance API session endpoints in Claude Platform serve Claude Enterprise organizations only. Compliance reviewers use them to list sessions from Claude apps and agents and to retrieve transcripts, in support of eDiscovery (electronic discovery) exports and data loss prevention (DLP) enforcement.

**Session.** One conversation with Claude.

**Transcript.** The ordered record of a session: user prompts, assistant responses, and tool calls with their results.

**Local session endpoints.** The family at `/v1/compliance/apps/sessions/local`, which returns sessions that run on users' machines.

**Remote session endpoints.** The family at `/v1/compliance/apps/sessions/remote`, which returns sessions that run in the cloud in Anthropic-managed environments. Two groups join them: Claude Tag sessions on a self-hosted runner pool, and sessions in the new projects experience, wherever they run.

**`product_surface`.** The response value that identifies the product behind a session. These values appear in the local family:

- `cowork`: Cowork in Claude Desktop
- `claude_code`: Claude Code in the terminal, in Claude Desktop, or in an IDE extension
- `claude_science`: the Claude Science desktop app (beta coverage)
- `claude_in_chrome`: the classic side panel and scheduled shortcuts of Claude in Chrome (beta coverage)
- values starting with `office_agents`: Claude for Microsoft 365 and the Google add-ins (beta coverage for the Google add-ins)

These values appear in the remote family:

- `cowork_remote`: Cowork in the cloud, including sessions started on claude.ai web or mobile and cloud runs of Cowork scheduled tasks
- `claude_tag`: Claude Tag sessions started in Slack (beta coverage)
- `claude_projects`: a project's conversation and its threads in the new projects experience (beta coverage)